Step 1 of the termination-review skill in Anthropic's employment-legal plugin gathers the basic facts. These are the employee's name (or role, if staying abstract), the jurisdiction where they work, the reason for termination (performance, misconduct, RIF meaning reduction in force, or position elimination), length of employment, age, whether other employees are being terminated in the same decisional unit or program, and the planned termination date. The skill notes that age is relevant to release requirements under older-worker protections, and that the decisional-unit question is relevant to group-termination release rules.